# Questions and answers: MCP servers outside Claude's Connectors Directory

**Is Claude limited to the services in the Connectors Directory?**
No. A Model Context Protocol (MCP) server that isn't listed can be connected in two ways. A remote server is added by its URL, which makes it a custom connector. In Claude Desktop, a desktop extension is the second way, and it runs the server on your own computer.

**Which third-party connectors can be added by URL?**
Any of them, provided that you have the URL of the connector's remote MCP server.

**Has a custom connector's service been verified?**
Custom connectors allow connections to unverified services. Since Claude can access those services and take actions in them, review the Security and privacy guidance before you add one.

**What does a desktop extension require?**
It needs the Claude desktop app, with you signed in to claude.ai. You install it in that app as a local connector.

**Our remote server is behind a firewall. What has to change?**
Claude's connection to a custom connector starts at Anthropic's infrastructure and has to reach the server from the public internet on port 443. Look up the outbound ranges on Anthropic's IP addresses page and allow them.

**How do I tell which route is mine?**
Look at what you were given. A server URL means adding a custom connector by URL, and a desktop extension means a local install in the Claude desktop app. If the service turns out to be in the Connectors Directory already, connect it from the directory.